"When will the next report arrive?" a store manager asks Ravi, just after he has lifted the pause on a Claude agent that compiles orders. Ravi starts converting time zones on paper, though the reply to his request already holds the answer.

He called Unpause Deployment (`POST /v1/deployments/{deployment_id}/unpause`), a beta Claude API endpoint for Managed Agents. It returns the deployment, a configured agent instance whose schedule is optional. In Anthropic's example, a report made every weekday morning has this `schedule`:

```json
"schedule": {
  "expression": "0 9 * * 1-5",
  "timezone": "America/Los_Angeles",
  "type": "cron",
  "last_run_at": "2026-03-16T16:00:09Z",
  "upcoming_runs_at": [
    "2026-03-17T16:00:00Z",
    "2026-03-18T16:00:00Z"
  ]
}
```

The type is `cron`, with an `expression` and a `timezone`. `last_run_at` gives the previous run, and `upcoming_runs_at` is an array of timestamps for coming runs, so Ravi reads the answer from that array.